**What comes bundled with Meta Ads by Markifact, and what does it connect to?**

The Claude marketplace listing shows three items under "What's included." The first is called Markifact, and it connects to `api.markifact.com`. The second is `getting-started`, which covers onboarding and the plugin's workflow. The third is `meta-ads`, which is for working with Facebook and Instagram ads through Markifact. If you are checking which address the plugin's listing names, `api.markifact.com` is the one shown, and it is attached to the Markifact item and not to the other two components.